**Q: My tool descriptions already say what each tool does. Do they really need editing when I turn on programmatic tool calling in the Claude API?**

Yes, if they don't state the shape of the result. With programmatic tool calling, Claude writes a script that calls your tools, and each result goes to that script. The script has to parse what comes back, so the description should say what form the result takes.

Here is a description for a tool named `get_employee_hours`, which returns one engineer's timesheet:

```
Returns one engineer's hours for the month as JSON: {"name": str, "billable_hours": float, "utilization": float 0-1}
```

It names the format (JSON), each field, each field's type, and the range of `utilization`. Write one like it for every tool the script may call.